Role and seat tier are two separate attributes of a member in a Claude for Government organization. The role decides what the member can manage. The seat tier decides which models the member can use and how much. Model access comes from the seat tier, never from the role, so making someone an Owner does not give that person any models.